Claude Fable 5 lengthens the typical turn on difficult work, and teams moving to the model find this one of the largest adjustments. At higher settings of effort (the control over intelligence, latency, and cost), a single request on a hard task can last many minutes. The effect is strongest when the model has to collect context first, then build, and then verify what it built.